Halfway through a long conversation about tile quantities, Greg realizes that it belongs with the rest of his kitchen renovation work in Claude. His first idea is to copy the whole exchange into a fresh chat in the right place.

A standalone Claude chat can be moved into a project as it is. Greg clicks the three-dot menu ("···") next to the chat's name and chooses "Add to project." The Move chat modal opens, where he browses or searches for his renovation project and clicks it.

The same dropdown menu within the chat also removes a chat from a project or moves it between projects. Moving a chat does not share its contents with neighboring chats: context crosses chats only when it is added to the project knowledge base.